Shrinking a long history by cutting Claude's old reasoning is possible in the Claude API, but a gap in the middle isn't. With blocks A, B and C from past turns, leaving out B while sending A and C is not allowed, and during a tool loop the option to omit earlier turns' reasoning doesn't apply. A request also fails with a 400 error if it alters, rearranges or partly removes consecutive blocks. These limits govern thinking blocks.